A smart-home agent on the Claude API polls thermostats and light sensors as it works. Before each new request, a helper function in the app goes back through the conversation and swaps old sensor readings for the word "stale".

That helper edits history, and this has two consequences. First, changing anything already sent can restart the prompt cache, which slows the first token. Second, under preserved thinking the API checks some edits to conversation history. Any application whose code alters earlier turns is therefore a candidate for a preserved-thinking migration, which the claude-api skill offers as the `preserved-thinking-migration` subcommand.

Only certain edits are checked, so the developer should compare the helper's behavior against the current Preserved Thinking documentation instead of assuming. If the real aim is a smaller history, context editing or server-side compaction restarts the cache only when it clears or summarizes.